**Isn't it obvious which issue matters most when a ticket lists two? I didn't think a Claude API router needed to be told.**

Spell it out anyway. When a customer presents multiple issues in a single interaction, a classifier on a Claude model such as `claude-haiku-5-5` might have difficulty identifying the primary concern. The fix is to clarify in the prompt how intents (the labels tickets are routed by) are prioritized. A clear order helps the classifier rank the intents it extracts and settle on the main one.

As an illustration, a team might add a line like this, with an order that reflects its own needs:

```text
If a ticket raises several issues, rank intents in this order:
Payment Processing, Network Connectivity, Product Information.
```